Before signing with a packaging supplier, operations manager Ingrid pastes the agreement into Claude and asks, "What do you think of this?" The reply summarizes the terms but flags little that worries her.

Role prompting, which means telling Claude what position to take, suits this task. A reference answer in the evaluation of the Claude Cookbook guide "Retrieval augmented generation" (July 2, 2024) said that giving Claude a specific role, such as General Counsel, improved its analysis of legal contracts. It described providing the role using XML tags. The role context helped Claude identify critical legal issues and risks that it might otherwise miss, and made the analysis more thorough and valuable.

Ingrid can assign Claude the role of General Counsel and then ask for a review of the agreement. The claim was written for older, Claude 3-era models and is not a measurement of current ones.